A developer at a sales training firm is writing an automated participant for Zoom calls and is unsure whether it should enter with its camera and sound on or off. The join example in the Windows Meeting SDK authentication guide, part of the Zoom plugin for Claude in anthropics/knowledge-work-plugins, answers with two flags on the `JoinParam4WithoutLogin` struct, which holds the parameters for joining without a login.

```cpp
JoinParam4WithoutLogin& param = joinParam.param.withoutloginuserJoin;
param.isVideoOff = true;   // Bot typically joins with video off
param.isAudioOff = false;  // But audio on to hear
```

Setting `isVideoOff` to `true` keeps video off, which is how a bot typically joins. Leaving `isAudioOff` at `false` keeps audio on so the bot can hear the meeting. Both values are set before the app calls `Join(joinParam)` on the meeting service.